# Choosing a tool-use approach in the Anthropic Ruby SDK

Tools let Claude call external functions. The Anthropic Ruby SDK supports three ways of working with them. In the snippets below, `client` is the SDK client and `GetWeather` is a tool class, meaning a subclass of `Anthropic::BaseTool`.

**Handle the calls yourself: manual tool handling.** Pass tool instances to `client.messages.create`. When the stop reason is `:tool_use`, extract the call, run your logic and send a `tool_result` back so the conversation can continue.

```ruby
message = client.messages.create(
  model: "claude-sonnet-5-6",
  max_tokens: 1024,
  messages: [{role: "user", content: "What's the weather in Boston?"}],
  tools: [GetWeather.new]
)
tool = message.content.grep(Anthropic::Models::ToolUseBlock).first if message.stop_reason == :tool_use
```

**See the input while it arrives: streaming tools.** Give the `tools:` array to `client.messages.stream` and watch for `Anthropic::Streaming::InputJsonEvent`. Its `partial_json` is the incremental JSON and its `snapshot` is the full JSON so far. For parsed tool calls, use `stream.accumulated_message.content.grep(Anthropic::ToolUseBlock)`.

**Let the SDK run the loop: the auto-looping tool runner.** This approach is in beta and lives under `client.beta`. It executes the tools and continues the conversation automatically.

```ruby
client.beta.messages.tool_runner(
  model: "claude-sonnet-5-6",
  max_tokens: 1024,
  messages: [{role: "user", content: "What's the weather in Boston?"}],
  tools: [GetWeather.new]
).each_message { puts _1.content }
```

| Need | Approach | Entry point |
|---|---|---|
| Your code executes the tool and returns the result | Manual | `client.messages.create` |
| Tool input as it streams | Streaming | `client.messages.stream` |
| Automatic execution and continuation | Tool runner (beta) | `client.beta.messages.tool_runner` |

A project that avoids beta features has the manual and streaming approaches to choose from.